The last few hours of a token-usage chart always slope toward zero, and the newsroom engineer who built it keeps getting asked whether reporters stopped using Claude at lunchtime. Her request to the Claude Enterprise Analytics API usage report sets `starting_at` and leaves out `ending_at`.

With `ending_at` omitted, the range ends at the earlier of the current time and 31 days after `starting_at`. For a recent start date, that means it ends now, which can be later than the data refresh. Cost and usage responses include a `data_refreshed_at` timestamp, and data after that time is incomplete. She should cut off or shade the chart at `data_refreshed_at`. Earlier points might be incomplete too, so recent values deserve a "provisional" label. The default also means that a `starting_at` set two months back returns only 31 days. These report endpoints are legacy but supported, and new integrations should use the Usage and Cost Analytics API.